**What is Bluefish? I saw the name in the Claude marketplace.**

Bluefish is a plugin listed in the Claude marketplace at claude.com/marketplace/plugins/bluefish. Its tagline there reads "Agentic Marketing for the Fortune 500". The plugin brings Bluefish data directly into Claude, and the listing states its purpose this way: "Ground every AI marketing decision with Bluefish data, directly in Claude." The listing describes that data as covering a brand's visibility, favorability and accuracy, along with the sources behind changes in them and the places where competitors are gaining. The marketplace page carries an "Add to Claude" link for the plugin.